Brainlabs CTO Ben Vincent regarded the media agency's Claude setup as the foundation rather than the finish line. That setup consisted of Claude Cowork deployed to about 1,000 employees, a library of roughly 400 employee-authored skills (custom additions that extend Claude's capabilities), and Managed Agents that trigger Claude inside Notion. "I think it's going to go so far beyond where we are now," he said in Anthropic's case study. He predicted that the agency would run "a bunch of agents hosted in a variety of places," expanding what the team can do on deep strategic work for clients.